Halfway through a subtitling job, an agent powered by Claude Sonnet 5.5 requests an action that the developer never coded. His function returns an empty string, so nothing happens on screen and nothing signals the gap.

With the computer use tool (`computer_toolset_20260801`), each call's `name` is a member, meaning one of the toolset's 17 actions. An action handler should dispatch on that name and raise an error for any member that it doesn't cover. In Python:

```python
def handle_computer_action(name, tool_input):
    match name:
        case "screenshot":
            return capture_screenshot()
        case "left_click":
            return click(tool_input.get("coordinate"))
        case "type":
            return type_text(tool_input["text"])
    raise ValueError(f"Unknown or unimplemented member: {name}")
```

Here `capture_screenshot`, `click` and `type_text` are his own functions, which act on the display. The calling code catches the `ValueError` and reports it to Claude as a `tool_result` with `is_error: true`. He adds a `case` for each further member that he implements.